**Q: My understanding is that the Claude for Manufacturing Quality Register only points to our NCRs and 8Ds and doesn't hold the actual documents. Have I got that right?**

Yes. The register carries each NCR (nonconformance write-up) and each 8D by reference, which means the identifier plus a one-line summary. The documents themselves are never placed on the page, and neither is any content from a redacted customer pack.

Holding only references does not make the page suitable for a general audience, though. Claude for Manufacturing treats the Quality Register as internal because it holds customer names and customer-notification deadlines. The plugin's `secret-config.md` file covers the related guidance under "The audience rule".